A newsroom's systems editor switched Claude off for the paper's whole Slack workspace, yet reporters say it is still on in one channel. He assumes his change failed.

The change can have worked exactly as written. In the `anthropic_beta_claude_tag_slack_workspace` resource of the Anthropic Terraform provider, `settings.enabled` is a Boolean that says whether Claude is on, and null clears it. The workspace's value does not override a channel's own: `true` stored on a channel turns Claude on in that channel even when the workspace stores `false`.

His workspace configuration reads:

```terraform
settings = {
  enabled = false
}
```

That line records the workspace's value only. The editor's next step is to check whether the channel itself stores `enabled` as `true`, since that would explain Claude being on there.